Fast mode carries premium pricing and requires a model that supports it, so model choice comes first when configuring it for Claude Managed Agents, a beta feature. Pick a model with fast mode support on Claude Managed Agents. Next, write the agent's `model` as an object rather than an ID string, and add the `speed` field with the value `"fast"`. In the Python SDK, an agent on `claude-opus-5-5` is created that way as follows:

```python
agent = client.beta.agents.create(
    name="Coding Assistant",
    model={"id": "claude-opus-5-5", "speed": "fast"},
)
```